Getting the commerce-agents shopping agent ready on the Claude Agent SDK involves an install, a credential and, where needed, a platform choice. Either of two credentials works: setting `ANTHROPIC_API_KEY`, or relying on an already authenticated Claude Code installation. The CLI that the SDK launches ships inside `claude-agent-sdk`. Platform selection is read from that CLI's environment, as `docs/deployment.md` describes. The package itself, `shopping_agent_sdk`, is installed with its dependencies by the repository's `scripts/install.sh`.